A beekeeping advice app built on Claude has a baseline and four tuned variants. Its developer notices that the grading script rejects answers that give hive weights in kilograms, patches the script, and plans to re-score only the newest variant to save time.

That shortcut would leave variants scored under two different graders. In the `/claude-api hillclimb` workflow, where an app is improved against a fixed eval over several rounds, a grader fix reaches every variant. Each one is re-graded in place from its stored outputs, so the existing answers are scored again under the corrected rules. Before the old grades are overwritten, the developer compares them with the new ones and answers two questions: how many cases moved, and did the ranking of variants change? Those answers determine whether the earlier rounds still stand or the loop should restart from baseline.